Four capabilities (`connect`, `postMessage`, `onConnect` and `onMessage`) are enough to keep a value in sync across instances of a Zoom App. The instance that changes the number updates and renders it locally, then broadcasts a `count-update` message, and every receiver replaces its count with the one in that message. The Zoom plugin for Claude demonstrates this in the Shared Counter example of its Collaborate mode guide:

```javascript
let count = 0;

async function increment() {
  count++;
  render();
  await zoomSdk.postMessage({
    payload: JSON.stringify({ type: 'count-update', count })
  });
}

zoomSdk.addEventListener('onMessage', (event) => {
  const msg = JSON.parse(event.payload);
  if (msg.type === 'count-update') {
    count = msg.count;
    render();
  }
});
```